A web agency's lead developer, Henrik, is past the experiment stage. His Claude Code plugin will be used in daily client work, mixes several kinds of parts, and he wants a model of how a well-organized one looks.

Among the three complete examples in the plugin-structure skill, standard-plugin.md is the match. The skill is part of the plugin-dev toolkit in anthropics/claude-plugins-official, and its README describes this example as a well-structured production plugin. It shows:

- multiple components: commands, agents, skills and hooks
- a complete manifest (`plugin.json`) with metadata
- a rich skill structure
- integration between components

It sits between minimal-plugin.md, which has a single command and a minimal manifest, and advanced-plugin.md, which is enterprise-grade. Henrik's plugin has more than one component and those components need to work together, which is what standard-plugin.md demonstrates.